**When a Claude answer is more than text**

Some information is easier to take in at a glance than to read in paragraphs, so the Claude apps can answer with visuals, either in place of text or next to it. A forecast or a recipe can arrive as a data display widget with real-world data (web and desktop, with web search enabled). An explanation can arrive as a diagram or interactive chart made for that one question, called a custom visual (beta, web and desktop only). A follow-up question from Claude can arrive as clickable options, called interactive inputs. Together these features are known as visual and interactive content.